A developer's own API key, exported in a terminal, can end up being used for model calls by a self-hosted Claude Managed Agents server, because Docker Compose forwards it. The same is true of a base URL or an auth token. Running `unset ANTHROPIC_BASE_URL ANTHROPIC_API_KEY ANTHROPIC_AUTH_TOKEN` before any Compose command prevents this. Stacks with additional Compose files also name every file, `docker-compose.yml` and any `docker-compose.override.yml` among them, as in `export COMPOSE_FILE=docker-compose.yml:docker-compose.egress.yml`. A custom project name goes in an exported `COMPOSE_PROJECT_NAME`.